Warehouse supervisor Bram can't get past the sign-in screen when linking his company Microsoft account to Claude. For authentication problems with a work or school account on Claude's Microsoft 365 connector, he can work through these checks:

- He chose "Work or school account." Such an account can't sign in through "Personal account."
- His Microsoft 365 license is active.
- Tenant-wide consent has been granted. He isn't a Microsoft Entra Global Administrator, so he asks his admin. Without consent, an error appears during authentication.
- His IT team may need to approve third-party app access, so the admin should check organizational policies.

The browser may also be at fault. Bram can try a different one, disable ad blockers and privacy extensions that might block authentication popups, or clear cookies and cache and try again.